During a code review at a school-timetabling company, a new hire notices two features wired in opposite ways. In one, a cheap Claude model asks a stronger model for help with conflicts it can't resolve. In the other, a strong model farms out hundreds of class notices to cheap ones. He proposes rewriting one for consistency.

Both designs already serve one goal. The first is the executor-advisor pattern, where an executor escalates hard decisions to an advisor. The second is the orchestrator-worker pattern, where an orchestrator delegates bulk work to lower-cost workers. On Claude Platform each is a multimodel strategy: it teams a frontier model with a lower-cost model so that most tokens fall under the lower rate.

A useful review question is therefore whether the lower-cost model handles most tokens in each feature. "Optimizing for cost and intelligence" has measured examples and covers both strategies.